Having a web API does not make a plant historian reachable if a firewall leaves no route to it from outside. That gap explains the rating "3 in theory, 7 in practice" given to AVEVA/OSIsoft PI despite its PI Web API. Ignition offers two paths, a web API or SQL queries straight against its database, and so lands at Tier 3 or 4. Both belong, with Wonderware and Kepware, to the historian/SCADA group that the Claude for Manufacturing `custom-connector` skill's known-systems reference describes as typically on-prem and behind a firewall.